**Onboarding conversation: who writes the schema for a Claude API tool?**

*New engineer:* Our Go service declares tools for Claude, but I can't find any JSON Schema in it. I thought each tool needed one.

*Mentor:* It does. Any user-defined tool in the Claude API has a `name`, a `description` and an `input_schema`, the JSON Schema for its inputs. That service uses the Tool Runner, a beta feature of the Claude SDKs, which generates the schema for you. In Go it works from `jsonschema` struct tags.

*New engineer:* Do the other languages use something similar?

*Mentor:* Each has its own starting point. Python's Tool Runner reads function signatures. TypeScript's reads Zod schemas. Java uses annotated classes, and Ruby uses subclasses of `BaseTool`.

*New engineer:* Then when would I write raw JSON?

*Mentor:* In three cases. One is the manual approach, where you handle tool use yourself without the runner. Another is an SDK that has no tool runner support. The third is PHP: `BetaRunnableTool` wraps a run closure around a schema that you write by hand, so nothing is generated there.

*New engineer:* With a generated schema, is there anything left for me to get right?

*Mentor:* The wording of the description. State when Claude should call the tool as well as what the tool does. A sentence like "Call this when the user asks about current prices or recent events" is the pattern. Recent Claude Opus models reach for tools more conservatively, and on those models trigger conditions in the description measurably raise the should-call rate, meaning how often the tool is called when a call is warranted.